A veterinary clinic wants its agent to check vaccine supplies through an internal function while keeping shell access.

`EnvironmentWorker`, the SDK worker for self-hosted Claude Managed Agents (beta), manages the `AgentToolContext` and toolset automatically, using the standard agent toolset by default. To customize the list, pass a `tools` (Go: `ToolsFunc`) factory that receives the session's `AgentToolContext` and returns the tools. It must list everything the agent can call, since the worker answers no other tool. This Python worker runs as an asyncio task that SIGINT or SIGTERM cancels:

```python
import asyncio
import contextlib
import os
import signal
from anthropic import AsyncAnthropic, beta_async_tool
from anthropic.lib.environments import EnvironmentWorker
from anthropic.lib.tools.agent_toolset import beta_bash_tool


@beta_async_tool
async def get_vaccine_stock(vaccine: str) -> str:
    """Look up the clinic's stock of a vaccine by name."""
    return f"{vaccine}: in stock"


async def main() -> None:
    environment_key = os.environ["ANTHROPIC_ENVIRONMENT_KEY"]
    environment_id = os.environ["ANTHROPIC_ENVIRONMENT_ID"]
    async with AsyncAnthropic(auth_token=environment_key) as client:
        worker = EnvironmentWorker(
            client,
            environment_id=environment_id,
            environment_key=environment_key,
            tools=lambda env: [beta_bash_tool(env), get_vaccine_stock],
        )
        task = asyncio.create_task(worker.run())
        loop = asyncio.get_running_loop()
        for signum in (signal.SIGINT, signal.SIGTERM):
            loop.add_signal_handler(signum, task.cancel)
        with contextlib.suppress(asyncio.CancelledError):
            await task


asyncio.run(main())
```